Claude Code offers three ways to identify an MCP server that users may add: by name, by command or by URL. A URL pattern may use `*` wildcards and goes under `serverUrl`. A command with its arguments is written as an array under `serverCommand` and must match exactly. A name, containing only letters, numbers, hyphens and underscores, goes under `serverName`, as in `{ "serverName": "github" }`. One object never combines them; every entry in the `allowedMcpServers` array carries a single key.